**What's Justin Steele's view on who should be building AI tools for nonprofits?**

Steele, co-founder of Kindora, points to people who understand their problem space and their communities. He argues that the social impact sector has the most to gain from AI but has been the slowest to engage. He built Kindora's fundraising product with Claude Code despite a background in chemical engineering and philanthropy rather than software development. "If you have a little bit of computational thinking mindset, you can do this," he said. Steele also sees the moment as urgent. In Anthropic's Kindora case study he said: "The people who are closest to the problem have the best solutions. This window won't be open forever."